**Choosing between `date` and `starting_date` for connector analytics**

The Claude API endpoint `GET /v1/organizations/analytics/connectors` returns connector usage for organizations on a Claude Enterprise plan, using an API key with the `read:analytics` scope. A request covers either one day or a range, and it uses `date` or `starting_date`, never both. Each is a UTC date in YYYY-MM-DD format, no earlier than 2026-01-01.

| Need | Parameters |
|---|---|
| Usage on one day | `date` |
| One aggregated row per entity over a closed range | `starting_date` and `ending_date` |
| One aggregated row per entity from a start day onward | `starting_date` alone |

**Pick `date`** when the question is about a particular day.

**Pick `starting_date`** when the question is about a period. This enables rollup mode, and the start day is included. Rollup sums addable counters across days but never sums a distinct count where that could double-count. Depending on the field, the range value is recomputed exactly over the window, is approximate with typical error under 2%, is null, or, for creation-event counts whose daily values cannot overlap, is an exact per-day sum. The field's own description says which.

**Add `ending_date`** to close the range. It is exclusive, is valid only with `starting_date`, and may be neither later than today nor more than 366 days after the start. Without it, the end is today, fixed when the first page is served and kept for the rest of the pagination sequence.

Either choice is subject to a typical 1-day lag that varies by query, and figures may shift by a few percent over the following days. A date that is too recent produces an error naming the latest available day.